**Design note: monitoring a self-hosted Managed Agents fleet**

Session events do not reveal every failure on self-hosted workers for Claude Managed Agents (beta). Monitoring therefore needs three inputs: queue statistics, worker logs and tool errors.

**Queue statistics.** `GET /v1/environments/{environment_id}/work/stats` covers work that nobody picks up. A session with no worker claiming it does not fail; it stays queued. Watch `depth`, the number of items awaiting a claim, beside `workers_polling`, the number of workers that polled within 30 seconds. A persistent zero in `workers_polling` has two things to check. A worker using an environment key may lack `ANTHROPIC_ENVIRONMENT_KEY` or `ANTHROPIC_ENVIRONMENT_ID` on its host. A custom-written worker may poll without the `Anthropic-Worker-ID` header, and only workers sending that header are counted.

**Worker logs.** Collect them, because a memory store sync failure is recorded there and never reported to the session. Log text also identifies specific faults. One worth an alert is `the work item carried no sessions token`, which in Go is the `ErrSessionMemoryNoToken` error. It comes with a failed work item and means that the item's per-session `secret` never got to the worker. Your code may have failed to forward it, or memory stores on self-hosted sandboxes may not be enabled for your organization. Forwarding the secret is the fix. A worker that both polls and runs sessions in a single process and still logs the message is a case for support.

**Tool errors.** One memory problem does reach the agent: a write refused by a read-only store comes back as a tool error.